Felix coordinates a three-month office move and would like a morning summary in the project's Slack channel. He hesitates to set one up, because the project will end and he does not want posts continuing in a channel nobody reads. He also expects to forget, weeks from now, exactly what he scheduled.

A daily recap in Claude Tag is not permanent. Scheduled work of this kind is called standing work, and it can be listed or canceled later. Felix can go ahead and create the recap with one message in a channel Claude is in:

```text
@Claude every weekday at 9am, post a summary of open threads in this channel and anything that looks like it's waiting on someone.
```

If he loses track of what is scheduled, he can list the standing work, and when the move is finished he can cancel the recap.